Amara looks after a server that runs her university lab's Claude Code cloud sessions. She finds folders from long-finished sessions accumulating on disk, and she also wonders whether a config file written for one session could affect another.

In Claude Code self-hosted environments (public beta, Team and Enterprise plans), each session has its own Claude config directory, whose location is in `CLAUDE_CONFIG_DIR`. It is written at session start from a snapshot of the runner host's config, and the runner process captures that snapshot when the runner itself starts up. Anything written into the directory is isolated to that one session, which answers her second question.

The leftover folders are expected. The directory remains under `<base-dir>/_sessions/` after the session ends unless the runner was started with `--remove-session-state`. If Amara doesn't want the directories kept, she adds that flag to her `claude self-hosted-runner` command.